**A researcher, a writer and an editor working on one article at a time**

A user asks for three specialist agents on Claude Managed Agents (beta) that produce articles one after another. The item-by-item pace might suggest the configuration used by a lone Q&A agent that farms out a question's reading to its own copies, where `workflows: {"type": "disabled"}` applies. That exception does not extend here. Specialists or helpers requested by the user count as a team, and a team runs with dynamic workflows on: `workflows: {"type": "enabled"}`.